Rutendo Tshabalala runs a small tutoring business and is budgeting for a homework helper that she wants to build on the Claude API. Months ago, a friend sent her a spreadsheet of API rates, and she has been multiplying her expected usage by those numbers. Before she takes the figures to her business partner, she wonders whether they still hold.

The place to check is Anthropic's pricing page. That page carries the most up-to-date prices for the Claude API, and it is where the Claude Help Center sent readers who asked about API costs, as of March 16, 2026. A spreadsheet copied months earlier only shows what the prices were when someone wrote them down. Rutendo should open the pricing page, read the current Claude API prices there, and rebuild her estimate from those numbers instead of her friend's copy.